**The stream-reading loop must not block**

The stream loop is the part of a Claude Managed Agents client that reads session events. With async tools on, the agent stays active while calls run, so this loop has to keep reading. Slow tools go to the background, and a chat client collects user input outside the loop as well. In Python, with `run` as your function that executes the tool and sends its result:

```python
import threading

if event.type == "agent.custom_tool_use" and event.evaluated_permission == "allow":
    threading.Thread(target=run, args=(event,)).start()
```

Record the event ID before starting, so the call runs once.